# The practice profile behind an infringement triage

The `infringement-triage` skill belongs to the ip-legal plugin (the IP Counsel Plugin) in Anthropic's claude-for-legal repository. It produces a list of flagged factors for attorney review, and its instructions to Claude begin with reading the practice profile, a configuration file stored at `~/.claude/plugins/config/claude-for-legal/ip-legal/CLAUDE.md`.

Five headings in that file supply five inputs. The user's role comes from `## Who's using this`. The enforcement posture comes from `## Enforcement posture`. The places where rights are registered and enforced come from `## IP practice profile`. Connected research tools come from `## Available integrations`, and the decision posture comes from `## Decision posture on subjective legal calls`.

Several of these inputs change the output. Enforcement posture is stated as aggressive, measured or conservative, and the routing suggestion that closes the triage should be consistent with it and with the approver named for the relevant type of letter. The "registered in / enforce where" entry determines which circuit's or jurisdiction's test applies by default. Two integrations are named, CourtListener and Solve Intelligence, and each affects whether the triage can cite case law, prior rulings or prior art. On decision posture the skill states a fixed rule: it never concludes on a subjective threshold.

A profile that still contains `[PLACEHOLDER]` has not been configured. In that case Claude is told to explain that the profile is how posture, jurisdictions and approval chain are tailored, and to present two choices. The user can run `/ip-legal:cold-start-interview`, which the prompt describes as taking 2 minutes, or can say "provisional" to have the triage run against generic defaults.